**The 128 MB limit on images in Claude Code**

128 MB is the largest image file that Claude can open in Claude Code; above that size none of the file is read. The error suggests resizing or exporting a smaller copy, and no action is needed when Claude follows that advice. When Claude halts instead, create a version below the limit, such as a lower-resolution export, and give Claude that file. The limit belongs to the Read tool, whose error starts with `File is too large to read as an image`.